The PII guardrail for a Claude customer support chatbot acts on the bot's responses: any personally identifiable information (PII) in a response gets stripped out. Anthropic recommends this step with a single exception, which applies only when the PII is both explicitly required and authorized. If just one of those conditions holds, or neither does, the information is removed. This guardrail is one of several additional steps that strengthen a deployed chatbot's input and output protections.